**Last month's session worked and today's fails. Can the environment ID tell me what config it had?**

*Several teammates edit our Claude Managed Agents environment, mostly its packages and allowed hosts.*

Not by itself. Environments in Claude Managed Agents (beta), the sandbox configurations that sessions reference by ID, are not versioned. Knowing that both sessions pointed at the same environment therefore doesn't tell you whether they ran under the same settings.

For an environment that gets updated frequently, keep your own record of the changes so you can tell which configuration each session used. A simple log works: note when each edit happened and what the `packages` and `networking` values became, then compare those entries with when each session was created.